**Filling the recent-ticket gap without a connector**

A technician describing recent work in conversation is enough to cover the maintenance history gap left when no live maintenance-system (CMMS) connector exists. Two other options do the same job: work orders for the asset, pasted or uploaded, and an export that the technician triggers on demand. Only one of these three cheap measures is needed. What they satisfy is step 2, the evidence-reading step, of breakdown-to-next-report, the Claude for Manufacturing skill that carries a diagnosis into the next production report.